Anthropic's Founder's Playbook asks founders in the Idea stage, the research phase before building, to get specific by turning an observation into a testable hypothesis. Its illustrative example begins with the observation "People struggle with expense reporting." The testable version says that finance managers at mid-market companies spend four-plus hours a week reconciling submissions because their current tools don't integrate with their accounting software. The rewritten statement identifies who has the problem, what it costs them and why it occurs.